**Q: What does the response look like after I create a tunnel with the Claude API? I need to define a type for it.**

Create Tunnel (`POST /v1/tunnels`) returns a `BetaTunnel` object, which represents an MCP tunnel. It has six fields:

- `type`: always `"tunnel"`.
- `id`: a string, the tunnel's unique identifier.
- `archived_at`: a date-time string or null.
- `created_at`: a date-time string.
- `display_name`: a string or null.
- `domain`: a string, the hostname that Anthropic assigns.

Make `archived_at` and `display_name` nullable in your type. Since the Tunnels API is in research preview (header `anthropic-beta: mcp-tunnels-2026-06-22`), the shape may change without a deprecation period.